**Adaptive thinking in production agents**

Adaptive thinking, in which Claude Opus 5 decides dynamically when to reason before answering and how much, lets a production agent connect problems instead of finding them one at a time. A compliance review app is one example. Toggling adaptive thinking on for its auto-review call lets the agent reason across report sections, so it can catch a wind load spec in section three that conflicts with the material spec elsewhere in the document.